# Design note: what Claude Desktop and the Microsoft 365 add-in share in the Enterprise Admin Console

An organization that manages Claude Desktop from the Enterprise Admin Console can manage Claude for Microsoft 365, the add-in for Excel, PowerPoint, Word, and Outlook, in the same place. Several settings serve both products, so a change made for one can reach the other.

**MCP server availability is shared.** Removing a server in the console withholds it from every member in both products. Giving a group's permission policy a server list that omits the server withholds it from that group, again in both. A second group whose policy selects the server keeps it available to a member of both groups, except where a tool rule removes it from the add-in.

**"Default state" isn't used by the add-in.** Setting a server to "Off" doesn't withhold it there. It works normally, and members can switch it off in the "Connectors" menu.

**The provider connection is shared.** The Connection page under Desktop 3P supplies the add-in's connection, but the add-in supports neither Bedrock Mantle nor a custom Bedrock base URL. With Mantle, members see "This add-in can't use your organization's inference provider". With a custom URL, they see "This add-in can't use your organization's Bedrock base URL".

That leaves two designs:

- **One connection.** Change it on the Connection page to something the add-in supports, knowing that Claude Desktop's connection changes too.
- **Separate connections.** Turn off "Allow sign-in from the Claude add-in" under Office Agents, deploy the add-in with its own connection, and ask members to select "Sign out".